When a server on version 2026-07-28 of the Model Context Protocol (MCP) answers a tool call, its output may be structured or unstructured. Unstructured output, such as a text message followed by a picture, can be several items of different types, and all of them go in the result's `content` field. Output that takes the form of a single JSON value counts as structured, and its place is the field named `structuredContent`.

```json
{
  "content": [
    { "type": "text", "text": "Tool result text" },
    { "type": "image", "data": "base64-encoded-data", "mimeType": "image/png" }
  ]
}
```